API keys lost some of their default power in Claude Console organizations on January 7, 2027. From that date, an API key cannot, by default, perform the operations that the Claude Platform classes as sensitive actions. Inviting a member to the organization is one example of such an action. Code that needs to carry out a sensitive action in a Claude Console organization should authenticate with an access token in place of the API key.